GitHub organization administrators may receive an email saying that someone has asked for Claude to have access to a private repository. Their approval is what enables that user to sync the repository and access it in Claude. Such an email comes from a member who didn't have the necessary permissions to grant access personally and who therefore submitted a request through the Claude GitHub App, used by Claude's GitHub integration.